**Q: My Python MCP client strips Claude's thinking blocks and sends each tool result as its own message. Why does the Messages API complain?**

Both habits depart from the pattern in the Model Context Protocol (MCP) Python client tutorial (2026-07-28 docs). Its `process_query` method sends the conversation to Claude through the Messages API and keeps looping for as long as Claude asks for tools. On every turn it does two things. It replays the assistant message exactly as it was returned, thinking blocks included; the tutorial's model, `claude-haiku-5-5`, thinks adaptively unless told otherwise. It also answers every `tool_use` block from that message (each one is a request to call a tool) inside one user message. The Messages API rejects a conversation in which the assistant message and that reply do not line up.